**Catching Slack requests that never mentioned Claude**

Some people post in a request channel and forget to tag `@Claude`. Claude Tag can pick those posts up on a schedule if the scheduling message asks for untagged posts by name. The example below requests a count, the top themes and whatever remains unrouted, every Friday at 3pm:

```text
@Claude every Friday at 3pm, post a summary of this week's requests: how many, top themes, and anything still unrouted, including posts that didn't tag you.
```

Its last phrase is what makes the summary sweep for unmentioned requests. This message sets up the weekly rollup, step two of Claude Tag triage.